**The `read:compliance_review_cases` scope and Get Review Notice**

The `read:compliance_review_cases` scope, held by an Admin API key, lets that key call Get Review Notice in the beta Compliance part of the Claude API. The endpoint is `GET /v1/compliance/review/notices/{notice_id}`, and it reads one review notice, meaning one message from Anthropic to an organization about its review cases or about the organization as a whole. The scope name mentions cases, yet it is the scope that covers reading a notice here.